Five questions draw out what analysts know about their data: what entity names mean, which identifiers are primary, how key metrics are calculated, what must be filtered out for data hygiene, and which gotchas trip up newcomers. Claude is told to ask them in a conversational way once the schema has been explored, rather than all together. They make up the Core Questions phase of data-context-extractor, a skill in the Data Analyst plugin of Anthropic's anthropics/knowledge-work-plugins repository.